A platform administrator adds a new vendor API to her company's agent. At first the calls never connect. She fixes one setting, and now they connect but the vendor rejects the key.

She met two separate allowlists in Claude Managed Agents, and they must agree. Both are named `networking.allowed_hosts`:

- The environment's list controls what the sandbox, where the agent's tools run, can reach at all. A host missing from it never connects.
- The vault credential's list controls where its secret may be substituted. The sandbox holds only a placeholder, which is swapped for the real key at egress. A host missing from this list gets the placeholder instead of the real key.

The vendor's host has to appear in both. The road trip planner quickstart in anthropics/claude-quickstarts lists this among its caveats.